A process engineer keeps fixing one fault on a troublesome line only to meet the next, while the manuals that might explain it sit unread, some in a foreign language. TAMKO Building Products faced this at its polyester mat plant in Columbus, Kansas. Its team gave AI years of process data, engineering drawings, equipment models and operating manuals, many in Italian because an Italian company built the plant. They also changed the question. Instead of hunting one problem at a time, they asked what the best settings for the whole line were and what they were missing. TAMKO's people then optimized production settings, installed new equipment and added automated controls. As CEO David Humphreys told Anthropic: "Our people made the changes. AI did the heavy lifting of figuring out what to change."